A product manager for a travel-booking assistant is planning next quarter. Her system has separate specialist agents for flights, hotels and refunds, and she fears that simplifying it would mean freezing features for one large rewrite.

Anthropic's October 22, 2026 article on folding subagents points toward simplification without demanding a rewrite. A subagent has its own context window, tools and instructions and is orchestrated by a coordinator. The article says that as models get more capable and agents get longer running, more of a system's subagents can be skills and tools: a subagent's prompts become skills and its API calls become MCP tools. It then states, "You don’t have to make that move in one step, though." The claim is that more subagents can change form, not all of them, so she can schedule one specialist at a time.